**Reading what another Claude Code mod sends to a model**

A caller of `$.model.complete` may pass its prompt as a plain string or as an array of `{ text }` blocks, but an observing mod can always get a single string. The user text arrives as `e.prompt`, with blocks joined in their order, and the system text as `e.system`, which is absent if none was supplied. The untouched arrays are in `e.promptBlocks` and `e.systemBlocks`, each appearing when that field was an array. This holds for text `prompt` requests without `tools` or `from`. The event to hook is `model.complete`.